Oleksandr runs a Model Context Protocol (MCP) server for a warehouse inventory system. Stock records change constantly. In his code, the change watcher starts as soon as a client subscribes, so an update sometimes leaves the server before the confirmation that the subscription exists.

That order breaks the MCP 2026-07-28 specification. After a `subscriptions/listen` subscription is established, `notifications/subscriptions/acknowledged` MUST be the first message the server sends that carries the subscription's ID in `io.modelcontextprotocol/subscriptionId`. The server MUST NOT send any notification on the subscription before acknowledging it. Oleksandr reorders his handler so that the acknowledgment for `listen-1` is written first, and only afterwards does any `notifications/resources/updated` message with that ID go out. On stdio, where all subscriptions share one channel, the rule applies per subscription ID, so messages from other subscriptions MAY come before the acknowledgment.